One Claude Messages API request that uses web search or another server tool might go through several summarization rounds. The number depends on where the token threshold is set and on the volume of generated output. The reason is timing: with server tools, every sampling iteration begins with a check of the trigger that belongs to threshold compaction, the beta feature enabled by the `compact_20260112` edit and the `compact-2026-01-12` header.